**Only when @-mentioned: quieting Claude Tag for a channel**

**Only when @-mentioned** is an option of a Slack channel's **How Claude participates** setting, which controls when Claude Tag replies to the channel's messages. It quiets the whole channel. You can select it by asking in Slack:

```text
@Claude only respond in this channel when someone @-mentions you directly.
```

Claude confirms the change, and it applies to everyone in the channel rather than only to you. One limit remains: threads Claude has already joined keep forwarding replies to it, and each of those has to be quieted from inside the thread.